A spreadsheet of on-chain wallets bound for Tres Finance needs a `name` column, an address column headed `address` or `identifier`, and a network column headed `network` or `platform`; `tags` and `description` may be included but are optional. Letter case and stray spaces in the headers do not matter, because Claude normalises them and accepts aliases. The uploaded file is picked up from `/mnt/user-data/uploads/` and read using pandas or openpyxl. These file-handling instructions come from tres-wallets-upload, a skill in the TRES Finance plugin for Claude Code.